`user_profile_id` on a Claude Platform workspace holds the ID of the attached user profile, the record for an end customer. To learn which workspaces block that profile's delete, list your workspaces with the Admin API (admin access required), read all pages, and look for the ID in this field. On Claude Platform on AWS, repeat the listing in each AWS account and region you use. After the delete, an archived workspace still shows the deleted ID in the field, and you can't clear it.